Many small reads can stay under one larger write charge, up to a point. In Anthropic's measurements, `max_tokens: 0` keep-alive requests that re-read a prefix in the 5-minute prompt cache cost less than the premium for 1-hour cache writes, until pauses of 45 minutes pushed their total past it. The cause is a cache read priced at 0.025x input next to writes at the standard multipliers. That price structure is Claude Fable 5.1's, and because cache read prices vary by model, the ratio should be checked for any other model.